Who made a request to Claude Managed Agents on Amazon Bedrock (beta) is expressed as one of four kinds of caller. A person appears as `BetaManagedAgentsPersonActor`, an IAM role as `BetaManagedAgentsRoleActor`, an IAM user as `BetaManagedAgentsIAMUserActor`, and the root user of an AWS account as `BetaManagedAgentsRootUserActor`. Code that meets an unfamiliar `type` should handle it as an unknown caller, according to Anthropic's documentation. The union of these four is `BetaManagedAgentsCallerIdentity`.